**How can I check programmatically where our members can run Claude Code and which extras are switched on?**

Request GET `/v1/compliance/organizations/{organization_id}/settings` from the Compliance API. It returns the settings in force for the organization, including these booleans.

For location, `claude_code_desktop_enabled` (admin label "Desktop", for Claude Code) covers Claude Code in the Claude desktop app, and `claude_code_web_enabled` ("Cloud sessions") covers cloud sessions.

For features, `claude_code_fast_mode_enabled` ("Fast mode") reports whether members can use fast mode, and `claude_code_workflows_enabled` ("Dynamic workflows") reports whether they can run dynamic workflows. `claude_code_security_enabled` tells you whether Claude Security is on; its label is "Turn on for your organization", for Claude Security.

A member's role may impose limits that these values don't show.